**Q: We run a lot of tests in Statsig, and I keep losing track of who changed which flag rule. If I hook Statsig up to Claude, can it only list flags, or can it dig deeper?**

It can go further than listing. The Statsig connector for Claude inspects four kinds of resources: feature flags, experiments, dynamic configs, and metrics. You can ask it to find a resource by name, and it can review targeting and configuration history, which is the part most relevant to following how a flag's setup changed. For experiments, it also retrieves the results that are available. All of this is limited to the Statsig project access you authorized when connecting.